# Claude Tag in Slack group DMs: identity, access and billing

Claude Tag is Claude working inside Slack, where people reach it as `@Claude`. Whose identity it carries depends on the kind of conversation. A group DM that includes Claude has a fixed answer to three questions: who acts, what it can reach, and who pays.

**Who acts.** In a group DM, Claude Tag operates under its own service accounts, just as it does in a Slack channel. It does not act as the person who wrote the message or as any other participant. A service account is an account that belongs to Claude itself in a connected system. An organization Owner provisions this identity, which consists of the Claude app in Slack, the Claude GitHub App on GitHub, and a service account in every other connected tool. Actions are attributed to those accounts, so a post comes from the Claude app and a pull request lists the Claude GitHub App as its author.

**What it can reach.** The connections available in a group DM are the ones an admin set for the workspace and for the organization. Connectors on a participant's own claude.ai account are a separate matter: Claude uses them only for a task that person asks for, after that person allows it.

**Who pays.** The organization is billed for the work Claude Tag does in a group DM. The cost does not fall on the seat of the user who made the request.

On identity and billing, then, a group DM matches a Slack channel, even though Slack calls it a direct message.